**Can Claude look up more than wallet balances with BlockchainQuery?**

Yes, balances are one of eight kinds of data that the BlockchainQuery listing in the Claude marketplace names. With the plugin, Claude can also query transactions, blocks, smart contracts, token metadata, staking positions, governance proposals and domain resolution. A single conversation could therefore move from an account's balance to one of its transactions and then to the block that contains it. The listing describes these as live lookups and says that all of them work without API keys or authentication.